Marco, a lab manager, keeps a text file of editing instructions on his desktop. Each time he wants Claude to tidy up a lab announcement, he opens the file, copies the instructions and pastes them above the text.

What Marco has improvised is close to a skill. A skill is a set of written instructions that Claude opens when a job matches it. Rather than Marco supplying the instructions with every request, Claude brings them in when the task fits. He can give Claude his rules in a chat and ask it to turn them into one, for example: "Make a skill so that when I say 'edit for clarity' it follows those rules." If Claude can't save skills for him, he can ask it for a step-by-step guide. Claude Academy's AI Fluency for Scientists course (beta) includes an exercise on making one.